**What has to be in place before I run several Claude Code sessions at once, and what does my job look like afterwards?**

Anthropic's AI-native SDLC playbook lists a CLAUDE.md as the prerequisite, because all sessions read that file. For infrastructure you need a git repository, since isolation comes from worktrees, and permission settings tuned so sessions aren't left waiting on approval prompts for commands the organization considers safe. The feedback loop from Stage 4: Test also helps, as a session that can verify its own work needs less supervision. As for the role, the playbook says the engineer's job shifts to orchestrating, and eventually to building and monitoring loops.